Claude Code users who want to work with New Relic telemetry data from their terminal can find a plugin for that purpose in the Claude plugin marketplace. The entry is named New Relic, its address is claude.com/marketplace/plugins/newrelic, and it sums itself up with the phrase "New Relic observability intelligence for Claude Code."